**Seeing a tool result where you expected a sync event (Python)**

While a self-hosted Claude Managed Agents server is still copying a turn's outputs, asking for the newest matching event yields the last tool result. The client pauses 5 seconds and asks again, up to 60 times, since a turn that changed no outputs never sends the preview sync event. With `betas` set to `["managed-agents-2026-04-01", "self-hosted-files-2026-12-09"]`, the repeated Python SDK call is `client.beta.sessions.events.list`:

```python
event_types: list = ["user.tool_result", "session.files_synced"]

for _ in range(60):
    events = client.beta.sessions.events.list(
        session_id, types=event_types, order="desc", limit=1, betas=betas
    )
    if events.data and events.data[0].type == "session.files_synced":
        break
    time.sleep(5)
```